A nonprofit's operations lead gave all forty staff the ability to make pages and mockups with Claude on Monday. By Wednesday the results work fine, but none of them use the charity's fonts or colors, and they could belong to any organization.

The missing piece is a design system in Claude Design. A design system holds the organization's brand, typography, color palette, and component patterns, and once it exists, every project the team creates reflects the brand automatically. Without one, Claude Design still produces functional designs, but they are generic.

For Team and Enterprise rollouts, Anthropic calls this the single most important step before launch: have an experienced designer set up the design system, and open broader access afterward. The operations lead did it in reverse order, so her next move is to get an experienced designer to build the system now.